**"Can view" and "Can edit" in shared Claude projects**

"Can view" and "Can edit" are the two permission levels for classic Claude projects shared on Team and Enterprise plans. "Can view" members see the project's contents, knowledge, and instructions and can chat within the project, but they cannot edit it. "Can edit" members can modify project instructions and knowledge, add or remove members, update member settings, and actively contribute to the project.